**Why a timed-out token refresh is never repeated**

A refresh request that hit its 10-second read timeout might still be running at `auth.claude.com`, so it must not be sent again. Anthropic's Python sample for Linked billing (Claude Platform OAuth is in beta) enforces this by allowing a second, identical request after a lost refresh only during the first 4 seconds, timed with `time.monotonic()`. Past that point the connection stays on hold and `RefreshOnHoldError` is raised, as it is when the second attempt ends in a transport error or a non-`200` status. The limit lives in `SECOND_REQUEST_DEADLINE_SECONDS`:

```python
REQUEST_TIMEOUT = httpx2.Timeout(10, connect=2)
SECOND_REQUEST_DEADLINE_SECONDS = 4  # keep this under the 10-second read timeout
```